# How to receive user-turn replays and match results to messages (TypeScript Agent SDK)

An app built on the TypeScript Agent SDK can ask for user turns to be replayed on the message stream and can link each result to the messages it answered.

**1. Turn replays on.** Set the `extraArgs` option to `{ "replay-user-messages": null }`. The stream then replays messages that your app sends without `isSynthetic: true`, along with turns whose `origin` kind is `peer` or `channel`.

**2. Recognize a replay.** It arrives as an `SDKUserMessageReplay`, with `type: "user"` and `isReplay: true`. Its `uuid` and `session_id` are required, so both are always there to index by. The content is in `message`, a `MessageParam`, and `parent_tool_use_id` is a string or `null`. The fields `isSynthetic`, `client_composed`, `tool_use_result` and `origin` are optional.

**3. Match the result.** On the final `SDKResultMessage`, `user_message_uuid` is the `uuid` of the message you sent that this turn answered. The plural `user_message_uuids` lists every message of yours that Claude Code answered in the turn. Both fields are optional and can be on success or error results, so handle their absence.

**4. Join with server-side timestamps if needed.** `request_sent_wall_ms` is the epoch time in milliseconds at which Claude Code dispatched the API request. It appears only alongside `user_message_uuid`, on a success result whose turn sent an API request.

```typescript
import { query } from "@anthropic-ai/claude-agent-sdk";

for await (const message of query({
  prompt: "Hello",
  options: { extraArgs: { "replay-user-messages": null } },
})) {
  if (message.type === "user" && "isReplay" in message) {
    console.log("replay", message.uuid, message.session_id);
  } else if (message.type === "result") {
    console.log("answered", message.user_message_uuid, message.user_message_uuids);
    if (message.subtype === "success") {
      console.log("sent at", message.request_sent_wall_ms);
    }
  }
}
```